**How does the tax-season-organizer skill's 1099 example decide whether I have a contractor's W-9, and what happens with someone I only know from a PayPal handle?**

The year-end 1099 worked example, from Anthropic's Small Business plugin, counts a W-9 as on file when an EIN (a taxpayer identification number) is recorded for the vendor in QuickBooks. Contractors without one go on a "Missing W-9 action list," which says that they must provide a W-9 before the business can file.

For a PayPal-only payee whose full legal name is unknown, the name has to be obtained first. In the 2024 sample data, that payee is Northwind Design, paid USD 2,100. Bob Nguyen, paid USD 1,030, is the other contractor listed. The action list links the IRS W-9 form at https://www.irs.gov/pub/irs-pdf/fw9.pdf.